**Questions and Answers: Patents in the claude-code-playground CLA**

*Which document do these answers describe?*
They describe CLA.md in the GitHub repository anthropics/claude-code-playground. The file holds version 2.2 of an Individual Contributor License Agreement (CLA) for the claude-code-playground project, owned and managed by Anthropic, PBC.

*What patent rights does a contributor grant?*
Section 3 licenses Anthropic, PBC and recipients of software it distributes to make, have made, use, offer to sell, sell, import, and otherwise transfer the Work, meaning the products that the company owns or manages. The grant is perpetual, worldwide, non-exclusive, no-charge, and royalty-free, and it is irrevocable except as section 3 itself states.

*Are all of a contributor's patents covered?*
No. Only claims licensable by the contributor are covered, and only where the contribution necessarily infringes them, either alone or in combination with the Work to which it was submitted.

*Can a patent license end?*
Yes, for an entity that sues. When any entity institutes patent litigation alleging that a contribution, or the Work contributed to, constitutes direct or contributory patent infringement, the patent licenses granted to that entity under the agreement for that contribution or Work terminate. Termination takes effect as of the date the litigation is filed, and cross-claims and counterclaims in a lawsuit are included.

*Must contributors disclose related patents?*
Section 5, Original Creation, has contributors represent that their submissions include complete details of any third-party license or other restriction associated with any part of their contributions, provided they are personally aware of it. Related patents and trademarks are named as examples. In the same section contributors represent that each contribution is their original creation, with section 7 handling submissions on behalf of others.